A flagged statistical issue may be a true error, or it may reflect a misreading of a practice particular to one discipline. A clean result raises its own question: were the right assumptions tested? Someone who knows the field can answer both. That is why users new to verifying paper statistics with Claude in Claude.ai should pick papers in their own area of expertise first, which also teaches best practices quickly.